A sports-statistics chatbot has changed models several times with a one-line edit. Its organization happens to be on legacy zero data retention (Legacy ZDR) from an old arrangement, and the developer assumes that Claude Fable 5.2 will be another one-line edit.

Retention terms need a look first. Claude Fable 5.2 and Claude Mythos 5.2 both require 30-day data retention. Neither model is offered under Legacy ZDR, with one exception: Anthropic can expressly authorize it. Both are also designated Covered Models. Before changing the model ID to `claude-fable-5-2`, the developer should confirm which retention arrangement applies to the organization. Without express authorization from Anthropic, the chatbot can't use either model under Legacy ZDR, and choosing Claude Mythos 5.2 instead doesn't avoid the requirement.